**Q: I'm new to the Claude API and noticed Eligibility Lists under the beta User Profiles area. What can you do with those endpoints, and can anyone use them?**

Access is restricted: only platforms that Anthropic has approved for this can call any of the Eligibility Lists endpoints. There are three operations, all GET requests under `/v1/user_profiles/eligibility_lists`:

```
GET /v1/user_profiles/eligibility_lists
GET /v1/user_profiles/eligibility_lists/{eligibility_list_id}
GET /v1/user_profiles/eligibility_lists/{eligibility_list_id}/content
```

The first is List Eligibility Lists, which returns the versions of a list, newest first. The second is Get Eligibility List, which reads one version. The third is Download Eligibility List, which downloads the file of one version.